**New channel matches our auto-join pattern. Claude never showed up. Why?**

Check whether Claude Tag is off for that workspace. An auto-join pattern normally makes Claude join a public Slack channel with a matching name when the channel is created or renamed. It doesn't join a new matching channel while the channel's workspace follows the off state on the **Slack** page, as happens after you turn off **Respond in all channels** to limit Claude to chosen channels.

Adding the channel takes two actions. Invite Claude to it in Slack, then open the channel's page under **Claude's access > Channels** and turn on **Enable Claude Tag in this channel** at the top of the **General** tab.